**Picking an input mode for a chat panel**

A product engineer at a bicycle-parts retailer is adding a chat panel where shop mechanics talk through repairs with Claude. Mechanics will ask follow-ups, send pictures of worn parts, and sometimes press a stop button. She also wants to change models midway through a conversation.

The Claude Agent SDK offers two ways to send input. A single-shot call passes one prompt string to `query()` and ends after Claude answers. Streaming input keeps the session open for more messages. An application that holds a conversation with Claude, such as a chat interface, should use streaming input, and it is the mode to use for these actions:

- attaching images to a message
- interrupting a response
- switching the model or permission mode while the session runs

Her chat panel needs all three kinds of action, so she builds it on streaming input.